Attributing model usage to a person works at a model gateway that you run in front of the provider, since a self-hosted Claude Managed Agents server drops the identifying headers from calls to an inference provider's own hostname. The gateway can read the session creator's single sign-on subject and the identity provider's `issuer_url` (`server` and `cma` with the server API key). It should meter with them, grant no access on them, and strip both before it forwards, as the subject may be an email address. The `inference.headers` sources are `creator_subject` and `creator_issuer`.